**Are stand-in metrics banned outright in `/claude-api hillclimb`?** A colleague told me so, and our full evaluation of a Claude-powered travel planner is too costly to repeat often.

They are allowed under conditions. Hill-climbing reruns an eval after each change to the app, and a behavioral proxy (a behavior measured in place of the real outcome) can serve in those rounds when the real outcome is too expensive to measure every time. Two obligations come with it. State at the start that the loop is scoring a proxy. Then, at the end, run the winning variant once on the real eval. What your colleague may be recalling is the warning against scoring a behavior that is merely assumed to track the goal.